Relying only on the `session.status_idled` webhook can leave an approval request unseen in a scheduled Claude Managed Agents run (beta). Because no client is attached when the run fires, a missed request leaves the run waiting indefinitely. The added safeguard is to list the events of `running` sessions and look there for tool calls that need approval. This step applies to deployments that use async tools, set with `async_tools: {type: "enabled"}`, since the idle webhook might not fire for those calls.